Lucía's sales-demo web app registers many listeners and never removes them, and she has lost track of which functions she attached. Removing a listener in the Zoom Video SDK for Web takes `client.off` with the event name and the handler function, and doing so prevents memory leaks. The example `ZoomEventHandler` class in the Zoom plugin for Claude keeps a record for this purpose in `this.handlers`, a `Map` keyed by event name:

```javascript
on(event, handler) {
  this.client.on(event, handler);
  this.handlers.set(event, handler);
}

destroy() {
  this.handlers.forEach((handler, event) => {
    this.client.off(event, handler);
  });
  this.handlers.clear();
}
```

The `on(event, handler)` helper calls `client.on` and stores the handler. Later, `destroy()` calls `client.off(event, handler)` for every stored handler and then clears the map. If Lucía registers through the helper, one call removes everything it tracked.